**Design note: hand-written and generated agents in one product**

*Context.* A documentation product on Claude Managed Agents has one support agent whose prompt the staff edit, and it also needs an agent for each project that a customer sets up. Every flow starts from an agent, a persisted, versioned configuration that is created once and referenced by ID whenever a session starts. Both kinds must therefore exist before any session can run.

*Principle.* The design follows "CLI for the control plane, SDK for the data plane." Agents and environments are relatively static resources managed with the `ant` CLI. Sessions are dynamic and belong to application code that uses the SDK.

*Support agent.* People maintain it, so it lives in a file synced with `ant apply`.

*Project agents.* These are provisioned programmatically, which is the case for the SDK's `agents.create()`, the in-code equivalent of a synced file. The call runs once when a project is set up, and the ID is stored in the project's database row. It does not run per request.

*Body for a project agent.*

```json
{
  "name": "Docs helper: Atlas",
  "model": {"id": "claude-opus-5-6", "effort": "medium"},
  "system": "Answer questions about the Atlas project.",
  "description": "Answers questions for the Atlas project",
  "metadata": {"project": "atlas"}
}
```

`system` is the system prompt, `description` is a string describing the agent, and `metadata` holds arbitrary key-value pairs, used here to record the project. All three are optional.

*Model form.* The required `model` field accepts a bare ID string or the object `{id, speed?, effort?, inference_geo?}`. Project agents use the object because they set `effort`. The support agent sets none of those keys and uses the plain string `"claude-opus-5-6"`.